If your event loop returns before the agent's turn has finished, the Go SDK's session tool runner for Claude Managed Agents stops with it, because the usual setup cancels the runner's context when the loop exits. The loop therefore keeps reconnecting until the turn ends. Sending the `user.message` event that starts the work is also the loop's job. The runner in question comes from `client.Beta.Sessions.Events.NewToolRunner` and executes allowed custom tool calls.